**Aren't Claude Tag Bundles just a shortcut for copying access between Slack channels? That seems like their only use.**

Sharing is one of four uses. A Bundle is a named set of access, such as connectors, repositories, and credentials, with optional instructions for Claude. Reach for one when you:

1. Want Claude to have identical access in several channels or across a whole workspace.
2. Grant teams their tools from a pipeline.
3. Need to take back access that a channel or workspace was given.
4. Need to update the instructions for a set of tools.

Instructions meant for a single channel or workspace are a different job, handled by changing Claude Tag settings. The Claude Tag API behind Bundle automation is a beta, available only to Claude Enterprise organizations.